A corporate strategy associate has a standing complaint about AI output: he spends as long fixing figures and checking names as he would have spent writing the piece himself. He wants to know what Anthropic says about this for its desktop agent.

Anthropic's deployment guide claims that Claude Cowork delivers finished deliverables, "not drafts that need another pass." Its examples include a financial model with formulas that tie, a competitive teardown with cited sources, and a customer response that sounds like the brand because it is grounded in the style guide and past replies.

The guide's reason concerns where the data comes from. Cowork pulls directly from a company's systems of record, such as Google Drive, Excel, PowerPoint, Slack and Teams, so the guide says the numbers and names are straight from the source. That addresses the figures and names the associate keeps correcting.